A volunteer treasurer for a community theater has been asked by the board to widen its list of possible donors. He knows perhaps a dozen local foundations by name and wants to know how large a pool he could search, and whether he could see how those organizations have actually given in the past.

The marketplace listing for Kindora Funder Discovery, a plugin for Claude, gives the scale. It says users can search "168,000+ foundations," analyze giving patterns, and explore millions of grant records, all directly from Claude. Those three activities match the treasurer's questions: searching widens the pool beyond the names he knows, while giving patterns and grant records show where money has gone. These figures are the listing's own claims. He can install the plugin with the "Add to Claude" button on its Claude marketplace page.